**Building a live writing tool: what can my frontend show the user if the model gets swapped?**

*First project on Claude. I've been told refused requests can be handed to another model, and I don't want the page to look glitchy.*

You're describing server-side fallback, a Claude API beta (`server-side-fallback-2026-07-01`, on supported models such as `claude-sonnet-5-5`) in which the API retries on another model after a safety-classifier refusal, provided the request includes `fallbacks`. A streaming client can do three things with it. It can render text as it arrives, it can mark the spot where a different model took over, and it can determine which model answered.

One exception matters if you request structured outputs. After a refusal partway through the stream, unfinished JSON can precede the `fallback` block, so parse the last `text` block.